**I had Claude hash an image inside the code execution container, then downloaded it with the Files API. The checksums don't match and my copy is bigger. Corrupted download?**

For a supported media format on the Claude API, that mismatch is expected. Image, video, and audio files that Claude produces in the code execution sandbox carry C2PA Content Credentials on download, meaning a signed manifest embedded in the metadata. The manifest takes a few kilobytes, which changes both the size and the checksum relative to the copy in the container. What you see in the image is unaffected. A comparison against the in-container hash will therefore fail for signed files, even when the download worked correctly.